Two JSON strings can encode the same value with different escaping, and Claude model versions differ in how they escape Unicode and forward slashes in tool inputs. Raw string matching on serialized input is therefore something a Claude API application should never do. Parse first, then compare. This Python example shows two spellings that differ as text and are equal once parsed:

```python
import json

a = '{"path": "a/b"}'
b = '{"path": "a\\/b"}'
a == b                          # False
json.loads(a) == json.loads(b)  # True
```

The parser is `json.loads()` in Python and `JSON.parse()` in JavaScript.